**I'm writing error handling for the Compliance API local session endpoints. Do they draw on the extra request budget, and what do 404 and 503 mean?**

The three endpoints under `/v1/compliance/apps/sessions/local`, which cover Claude Enterprise sessions on users' machines, count only against the shared Compliance API rate limit. The second request budget applies to the remote session endpoints, not to these.

When local sessions are not available to your parent organization, all three return 404 with the message `Local sessions are not available.` When session listings or captured content are temporarily unavailable, they return 503 instead. One further 404 case exists: the retrieve and messages endpoints return it for local sessions under zero data retention (ZDR).